**Q: Holding effort equal, how many points does the jump from Opus 5.5 to Fable 5.2 add for agentic coding, and at what price?**

Anthropic's internal agentic-coding benchmark has both models at `medium` effort. Claude Opus 5.5 scored 86.6% at $0.84 USD per attempt. Claude Fable 5.2 scored 88.9% at $1.34 USD per attempt, so the gain was 2.3 points for $0.50 USD more per attempt.

Read the numbers with three details in mind. The Fable 5.2 score comes from a single run. `medium` is the default effort for Opus 5.5, while Fable 5.2 defaults to `high` on the Messages API. The costs are per attempt, not per solved task. Fable 5.2 also carries data retention requirements that you should check before testing it.